About 30 days after a Claude Code session last saved a file backup, the retention sweep deletes that session's backups; that is the default period. The checkpoint list outlives them. Resume an old session, run `/rewind`, and the checkpoints are still listed, but choosing one may produce `No files were restored` because its backups are gone. For a longer retention in sessions you start from now on, increase the value of the `cleanupPeriodDays` setting.